**The result `a plugin declined the resume:`**

When Claude's `SendMessage` call comes back with `a plugin declined the resume:` and a reason after it, a Claude Code mod has refused to let a finished or stopped subagent run again. That subagent is left unchanged, with no run started. A mod can refuse a resume but can't alter it, since a changed event handed to `next`, with another `model` for instance, is ignored. On Claude Code v2.1.299 or later, the refusal comes from an `agent.spawn` hook that returns this object:

```js
{ deny: reason }
```